**I'm pretty new to all this, and I had the impression that Laravel Boost only looks over finished code once I'm done writing it. Is that how it works?**

No. According to its Claude marketplace listing, Laravel Boost enables real-time assistance with Laravel's conventions and best practices while you code, so the help is meant to arrive during development. The listing ties this to how the plugin runs. It operates as an MCP server (a process that Claude connects to) through the command `php artisan boost:mcp`, and this gives Claude direct access to your Laravel application's structure and capabilities. With that connection in place, the listing says, you can get guidance on the way Laravel expects things to be done as you are writing the code.